Kwame has just inherited a JavaScript project. One test file fails now and then, and he wants more than raw output: he wants the results interpreted and some idea of what to change.

The `/test-file` example slash command for Claude Code, from the plugin-dev plugin's command-development skill (anthropics/claude-plugins-official), covers both steps. Saved as `.claude/commands/test-file.md`, it takes the file path as `$1`, its first argument, and runs the tests through inline bash. The body reads:

```markdown
Run tests for $1:

Test execution: !`npm test $1`

Analyze results:
- Tests passed/failed
- Code coverage
- Performance issues
- Flaky tests

If failures found, suggest fixes based on error messages.
```

Flaky tests are on the analysis list, which matches Kwame's problem. The request for fixes applies only when failures are found. The example's usage line is `/test-file src/utils/helpers.test.ts`.